**Lookup guide: which area of the Zoom Video SDK for React Native holds what**

The partner-built Zoom plugin for Claude, published in Anthropic's knowledge-work-plugins GitHub repository, has a module map for React Native in its video-sdk skill. According to that map, the Zoom Video SDK for React Native has three areas, which are the core wrapper, helpers, and types and enums. This guide covers the last two, starting from the topic a developer has in mind.

**Topics that the map places under helpers**

- For sessions or users, look to the session/user helpers.
- Audio, video and share appear together as the audio/video/share helpers.
- Chat sits on one line with the command channel.
- Recording is grouped with live stream and live transcription.
- Phone, CRC, annotation and subsession helpers make up the final group.

**Topics that the map places under types and enums**

An enum is a fixed set of named values. The map gives this area three lines.

- Configuration for joining or initializing falls under the join/init config types.
- Events are covered by the event enum/type map.
- Errors, statuses, permissions and resolutions are covered by the error/status/permission/resolution enums.

**When a task touches both areas**

Some questions lead to two lines of the map. A developer working on video would find the feature listed among the audio/video/share helpers, while resolution appears among the enums. Someone dealing with a session would see session listed with the user helpers, and would turn to types and enums for the join config types.

A topic that matches neither list may belong to the remaining area, the core wrapper, which the map presents first.